Canceling a batch or archiving an agent, session or workspace on Claude Platform on AWS is done with a `POST` to a sub-path, and each of these has its own AWS IAM action. The workspace route, `/v1/organizations/workspaces/{id}/archive`, is the only CloudTrail Management event of the four and needs `ArchiveWorkspace`. Three Data events remain: `/v1/sessions/{id}/archive` needs `ArchiveSession`, `/v1/agents/{id}/archive` needs `ArchiveAgent`, and `/v1/messages/batches/{id}/cancel` needs `CancelBatchInference`. Policies prefix these names with `aws-external-anthropic`.